Two agent runs at a video game studio triage bug reports in parallel on the studio's own hardware. One records a known crash in shared notes, yet the other checks a moment later and finds nothing. The notes are a Claude Managed Agents memory store (public beta), a collection of text documents that persists across sessions, and the environment is `self_hosted`.

In that setup the store is a synced local copy, not a live mount. The SDK worker, `EnvironmentWorker`, downloads each attached store to `/mnt/memory/<store-name>/` and reconciles it with the store on an interval. A write becomes visible to other sessions only after sync, which explains the delay. If a local change conflicts with the store, the conflict resolves in favor of the store, so the studio should plan for that when both runs edit the same file.